Halfway through a streamed answer in a PHP trivia-night hosting tool, the text stopped arriving and the host's screen sat frozen for minutes. The developer's first idea is a hand-written watchdog that tracks the time since the last piece of data.

The Anthropic PHP SDK has that watchdog built in. Once a stream has started, it fails by default after 5 minutes without any data. The `streamIdleTimeout` request option sets a different limit, counted in seconds. It is supplied through `RequestOptions::with(...)` the same way as the `timeout` option, either on the client for every request or on an individual request:

```php
use Anthropic\RequestOptions;

$client = new Client(
    requestOptions: RequestOptions::with(streamIdleTimeout: 30),
);
```

With this client, a started stream that stays silent for 30 seconds fails instead of hanging for the default 5 minutes.